**Q: New admin here. If our bootstrap server goes down at 2 p.m., does everyone who has Claude Desktop open get kicked out? And is the config saved to disk?**

People who already have Claude Desktop running keep working. The app holds the full response from the bootstrap server (your HTTPS endpoint that returns each user's configuration) in memory. During an outage it keeps using that in-memory response and retries, so active users aren't disrupted until they relaunch.

The app doesn't save the full response for the next launch, which is why a relaunch during the outage is where users feel it. One caveat about disk: files that the app writes for crash reporting can hold values from the response.